**Q: I'm looking at the dashboard database behind Claude for Manufacturing. What are the collections, and how are the record keys built?**

A: There are two collections. `pulse_days` holds one record per production day, keyed `<site>_<YYYY-MM-DD>`, for example `Fairview_2026-08-31`, and its records follow `contracts/pulse-day-record.md`. It backs the Operations Command Center. `ncrs` holds one record per NCR (nonconformance report), keyed `<site>_<ncr_ref>`, for example `Fairview_NCR-2026-0141`, and follows `contracts/quality-register-record.md`. It backs the Quality Register. Both keys begin with the site name, and because each write is a `set` by key, writing the same key again overwrites the earlier record.